Version 1.0 marks a dividing line in how the Anthropic Python SDK makes its HTTP requests to the Claude API. Anyone who assumes that the `anthropic` package sits on `httpx` is mistaken for 1.0 and later releases, which are built on a different package. The SDK's timeout class reflects this, since `anthropic.Timeout` is simply the `Timeout` class of that package. Its name is `httpx2`.